A contractor hands over a farm-advisory chatbot and says that the setup for charging cooperatives is finished. The in-house developer wants to verify this without connecting a real customer.

The app's page in the Claude Console answers it. For Linked billing (beta on the Claude API), where customers pay through their own Claude organization, a complete OAuth app looks like this:

- No warning appears that the app can't authenticate.
- The **Client authentication** tab shows the identity provider and its **Expected audience**, the value that the back end's client assertions carry in `aud`.
- That tab also shows the operator service account, which bills customers, and the default workspace, where customers' access tokens run.
- The **Permissions** tab has `billing:attribution` turned on under **Billing**.
- **Offline access** is also on there, if the app uses refresh tokens.

After any fix, wait a few minutes before linking anyone.